**Globs under `skills` in `ant apply`**

A glob (a wildcard path pattern) can stand in for a path in files managed by `ant apply`, the `ant` CLI command (1.30.0 or later) that syncs Claude API resources with files. Under `skills`, the glob references each skill it matches and skips other matches, such as a README.

```markdown
---
name: Code reviewer
model: claude-opus-5-6
skills:
  - ../skills/* # every skill under skills/
---

You review pull requests for correctness, security, and readability.
```

If a glob or a plain path matches nothing, `ant apply` reports an error.